**One organization-provided MCP server is missing in Claude Code**

When most of the MCP servers that an organization provides appear in Claude Code but one does not, running `/status` is a useful step, because Claude Code records a notice there for any entry it dropped. A single failed validation check is enough to drop an entry, and that failure does not affect the remaining ones. This per-entry handling applies to the `managedMcpServers` managed setting, available from v2.1.259. Organizations that use a Claude apps gateway get identical checks at the gateway's boot.